# Code review: the follow-up request in an MCP sampling tool loop

**Context.** An existing Model Context Protocol (MCP) server uses sampling, in which the client's LLM generates on the server's behalf. The feature is deprecated as of protocol version `2026-07-28`, and new implementations SHOULD NOT adopt it. The client has declared `sampling.tools`. The LLM returned two `tool_use` blocks in a single result, one `get_weather` call for Paris and one for London. The draft follow-up `sampling/createMessage` sent only the Paris result, with no history and no tools.

**Comment 1: resend the conversation.** `messages` should hold the original user question, then the assistant message with its `tool_use` blocks, then a user message with the results.

**Comment 2: answer every call.** A result can request several tools at once, each under its own `id`. Each needs a `tool_result` whose `toolUseId` equals that `id`. Results go in a `role: "user"` message that MUST contain only tool results, and each block's `content` is an array.

**Comment 3: include `tools` again.** Each definition keeps its `name`, `description` and `inputSchema`.

Corrected `params`:

```json
{
  "messages": [
    { "role": "user", "content": { "type": "text", "text": "What's the weather like in Paris and London?" } },
    { "role": "assistant", "content": [
      { "type": "tool_use", "id": "call_abc123", "name": "get_weather", "input": { "city": "Paris" } },
      { "type": "tool_use", "id": "call_def456", "name": "get_weather", "input": { "city": "London" } }
    ] },
    { "role": "user", "content": [
      { "type": "tool_result", "toolUseId": "call_abc123",
        "content": [{ "type": "text", "text": "Weather in Paris: 18°C, partly cloudy" }] },
      { "type": "tool_result", "toolUseId": "call_def456",
        "content": [{ "type": "text", "text": "Weather in London: 15°C, rainy" }] }
    ] }
  ],
  "tools": [
    {
      "name": "get_weather",
      "description": "Get current weather for a city",
      "inputSchema": {
        "type": "object",
        "properties": { "city": { "type": "string" } },
        "required": ["city"]
      }
    }
  ],
  "maxTokens": 1000
}
```